**Resumable Messages: supported models**

Resumable Messages (beta header `resumption-2026-10-08`) lets a request pause partway through a turn and continue later with a token. The beta feature supports these 14 Claude models:

* `claude-fable-5-2`, `claude-fable-5-1`, `claude-fable-5`
* `claude-mythos-5-2`, `claude-mythos-5-1`, `claude-mythos-5`
* `claude-opus-5-6`, `claude-opus-5-5`, `claude-opus-5`, `claude-opus-4-8`
* `claude-sonnet-5-6`, `claude-sonnet-5-5`, `claude-sonnet-5`
* `claude-haiku-5-5`